The portfolio-rebalance-review skill in Anthropic's Claude for Financial Advisors plugin tells Claude to close a review by offering only those follow-up directions that the run can actually deliver. An analysis-only pass has no rebalance plan or memo to go deeper into. If Step 2b, the analytics step, didn't happen because the analytics platform isn't connected, the analytics are offered as something that could be run, not as something waiting to be shown. If the advisor didn't agree to saving a portfolio on the platform, neither the analytics nor anything that reads them is offered.